**Q: I built a Claude Code plugin and want to contribute it to Anthropic's collection. Do I open a pull request against anthropics/claude-code?**

No, that is the wrong repository for a new plugin. Anthropic develops its Claude Code plugins in a separate GitHub repository, anthropics/claude-plugins-official, at https://github.com/anthropics/claude-plugins-official. The plugins README in anthropics/claude-code says so directly under its Contributing heading: "New plugins belong in claude-plugins-official." A plugin here means an extension that adds things like custom slash commands, specialized agents, hooks or MCP servers to Claude Code, and development of Anthropic's own plugins, along with new contributions, happens in claude-plugins-official.